Why would a session capped at $1.25 (an `amount` of `"125"` cents) end up costing slightly more than that at list rates? In the Claude Managed Agents beta, a model request that is in progress is not cut off when it crosses the cap. It finishes, and the check that halts further requests comes afterward, in the gap between requests. A small overshoot of this kind is expected behavior for the hard ceiling set by the session's `budget` and its `max_list_cost`.